**Q: When Claude lines companies up side by side using the competitive-analysis skill in anthropics/financial-services, do the cells just show dot scores?**

No, every cell holds both a three-dot rating and the actual figure behind it. Step 7, comparative analysis, puts the dimensions in rows and the companies in columns. The skill's sample table compares scale, growth and margins:

```
| Dimension | Company A | Company B | Company C |
|---|---|---|---|
| Scale | ●●● $160B | ●●○ $45B | ●○○ $8B |
| Growth | ●●○ +26% | ●●● +35% | ●●○ +22% |
| Margins | ●●○ 7.5% | ●○○ 3.2% | ●●● 15% |
```

In that sample, Company B's scale reads ●●○ with $45B beside it.